Priority Tier on Claude Platform is billed under a different model, so its costs are absent from `/v1/organizations/cost_report`, the cost endpoint of the legacy Usage and Cost API for Claude Console organizations. Its usage can still be tracked. Call the usage endpoint, `/v1/organizations/usage_report/messages`, filter or group by the `service_tier` dimension, and look for the value `priority`.